**Q: Claude Opus 4.5, extended thinking. There's an effort level and there's a thinking token budget. Which one do I tune first?**

Begin with effort. Choose the level that fits the task, and after that size `budget_tokens`, the token budget for thinking, according to how much reasoning depth the task calls for. On Claude Opus 4.5 the two settings work side by side, so you don't have to pick one over the other.

Among models that offer only extended thinking, Claude Opus 4.5 is the sole one that supports effort. Its model ID is `claude-opus-4-5-20251101`. Keep in mind that it's deprecated on Anthropic-operated platforms, while partner-operated platforms set their own retirement schedules.